**Placing the PwC story in context**

A business reporter drafting a piece on consulting firms and AI wanted one accurate sentence describing the firm in Anthropic's customer Q&A and how it relates to Anthropic. The firm is PricewaterhouseCoopers, or PwC, a global professional services firm that offers audit, tax and consulting services to businesses and organizations worldwide. According to Anthropic's customer Q&A with PwC, the two companies had recently announced an expanded alliance. That alliance covers two areas: PwC's work for its clients, and the firm itself. The reporter could therefore write that PwC, an audit, tax and consulting firm, had an expanded alliance with Anthropic spanning client work and the firm, attributing the description to Anthropic's Q&A and noting that the announcement was recent as of that piece.